Lena's developers keep the company's naming conventions and build steps in a wiki page, and each of them copies it into Claude Code at the start of a session. She is looking for a shared memory that every teammate's Claude Code would draw on.

Claude.md files are currently the primary mechanism for team memory and knowledge sharing in Claude Code. Lena can put the conventions into a standardized Claude.md file and ask the IT team to inject it into the `.claude` directory on every machine. Enterprise teams often do this to keep the configuration consistent across the organization.

She shouldn't plan around anything more elaborate at this point: more advanced team memory features are being explored, but they are not yet available.